**My anthropic-sdk-java tests came back green even though no mock server was running. A colleague says that result shouldn't be trusted. Is she right?**

She is. Most tests of the Anthropic SDK for Java depend on a mock server generated from the OpenAPI spec, and CONTRIBUTING.md warns about this exact case: "Without a mock server the suite does not merely fail — a large number of tests never run at all, so a green result is not meaningful." A pass in that situation can simply reflect the many tests that never executed. The advice to contributors is to check that the test count looks complete. Running `./scripts/test` starts a mock server for you.